**Turning the dial to the top didn't help**

A developer at a game studio uses Claude Sonnet 4.6 to click through settings menus in nightly builds. Hoping for fewer misclicks, he pushed the model to its highest setting. Token use went up, and he can't see any gain in accuracy.

That matches internal benchmarking for the `computer_20251124` computer use tool, the beta-header version through which Claude Sonnet 4.6 and Claude Opus 4.6 support computer use. On these two models, the suggestion is to avoid an `effort` of `max`, because it adds token cost and does not improve accuracy on UI tasks. The suggested default is `medium`, which gave the best ratio of accuracy to cost.

He should change `effort` from `max` to `medium` for the menu tests. The same choice applies if he moves the job to Claude Opus 4.6. Claude Opus 4.7 is different, with `high` as its suggested default for this tool.